**I'm new to this and keep seeing "Hubstaff MCP server" mentioned alongside Claude. What is it supposed to do, in plain terms?**

It gives AI tools a way to make use of workforce data. Hubstaff's listing in the Claude marketplace states the purpose this way: "The Hubstaff MCP server enables AI tools to understand and work with workforce data in real time." That sentence makes two claims. AI tools can both understand the data and work with it, and they do so in real time. The same listing adds that users interact with Hubstaff data through natural language and agent workflows.